School office staff use a Claude API assistant to send announcements to several classes at once. To save time, its developer dispatches each message the instant its streamed instruction appears finished, then wonders whether that is sound.

It isn't, even with strict tool use, where `strict: true` on a tool definition holds inputs to your JSON Schema. The signal the developer relies on is `content_block_stop`, the event that closes one `tool_use` block. A closed block is no permission to execute. The stream can still go on to end with an `error` event or with a stop reason other than `tool_use`, and then none of its calls are safe to run, closed or not. With `claude-opus-5-6`, queue each announcement as its block closes, and send the queue only after `message_stop` arrives with stop reason `tool_use`.